Setup and service notices from Anthropic go to one address chosen while the Anthropic organization for Claude Models on Google Cloud (Anthropic managed) is being set up. For a customer who enables HIPAA readiness, that same address is also recorded alongside the acceptance of the Business Associate Agreement (BAA). The address in both cases is the contact email address, entered after clicking **Activate** on the Claude page.